**Which signing algorithm and key format does Claude Tag use for its JWT bearer credential?**

RS256, with an RSA key. When a Bundle holds an `oauth2_jwt_bearer` credential, Claude Tag signs a JSON Web Token (JWT) with RS256 and trades it for an access token as RFC 7523 describes. Claude Tag then places the access token in the `Authorization` header, and any `Authorization` header that Claude sent is removed.

You provide the key in `auth.private_key`. The field is required, and its value must be an unencrypted RSA private key in PEM format. It's also a secret field, so responses leave it out of `auth`. The Claude Tag API is in beta and open to Claude Enterprise organizations only.